`forms.md` in the PDF Agent Skill is a second file that `SKILL.md`, the Skill's main instructions, refers to. A user attaches `/mnt/uploads/order_form.pdf` and writes "Fill out this PDF based on what you know about me". Claude, on a supported model such as `claude-opus-5`, reads the main file and then follows the reference:

```bash
cat /mnt/skills/pdf/SKILL.md
cat /mnt/skills/pdf/forms.md
```

These are two separate Bash tool calls, and each returns its file's contents as a tool result.